For Claude Code users building commerce agents, a plugin comes as part of the working reference that Anthropic announced on Sep 2, 2026. That reference is the commerce agents blueprint, which lets developers avoid starting from nothing when they build an agent for the customer (a shopping agent) or an agent for the store (a merchant agent). Anthropic's changelog names the Claude Code plugin as included in the blueprint.